Ren designs tabletop games in the evenings after a day job and guards those hours closely. Before committing to a whole course about AI and creativity, Ren wants a quick look that shows whether it is meant for someone like them.

The opening lesson of the Claude Academy course "AI Fluency for Creative Work" serves that purpose. It is titled "Welcome to AI Fluency for Creative Work" and includes a 5-minute video. By the end of the lesson, Ren should be able to understand who the course is for and what it will and won't do. Ren should also be able to recognize the central stance, which is to begin without AI and let analysis determine whether and how to opt in, and to name the concerns that the course helps creators navigate.